**Design note: reliability rules for scripts and workflows in Agent Skills**

Agent Skills let Claude follow packaged instructions from a `SKILL.md` file and run bundled utility scripts through bash. This note records how such scripts and their surrounding instructions should be built.

*Responsibility sits in the script.* When a problem arises, the script is expected to solve it instead of passing it along to Claude. Its error handling should be explicit, and the messages should be helpful enough to act on. Each script carries clear documentation. Unexplained numbers, known as "voodoo constants," are excluded: any value in the code needs a justification.

*Critical operations get checked.* A Skill should include validation or verification steps wherever an operation is critical, and feedback loops wherever quality is critical. One established shape is plan-validate-execute, in which Claude writes a structured plan, a script validates it, and only then is it carried out. For a batch update of PDF form fields the sequence is analyze, create a plan file such as `changes.json`, validate the plan, execute, verify.

*Instructions match that rigor.* Workflows are written as clear steps. Terminology stays consistent across the whole Skill, and examples are concrete, not abstract. Information that depends on the date is omitted or set aside under an "old patterns" heading.

*Size remains bounded.* Adding validation steps lengthens the instructions, but the `SKILL.md` body should still come in under 500 lines, the budget for optimal performance. Detail beyond that moves into separate files that Claude reads on demand, following progressive disclosure.